**Q: Claude Code is telling me auto mode's built-in safety check is ending. My teammate doesn't see this. Who gets the message?**

The warning was added in Claude Code 2.1.339 on December 7, 2026. It appears in sessions that connect to Anthropic directly or through a gateway and don't get the server-side check that replaces the built-in one. A session outside those conditions, or on an older version, wouldn't be expected to show it. The release also added a second warning, for sessions connecting to Anthropic directly or through a gateway, about what will change for hooks that edit tool input after the built-in safety check ends.